Once the email, call script and LinkedIn drafts are done, the seller gets an account of the reasoning behind them: two to four sentences on the signals chosen and why, any assumptions, and other angles that could work. An offer to enroll the contact in a sequence comes next, but nothing is enrolled until the seller asks to send or enroll. These instructions to Claude are the annotation step and the enrollment condition of compose-outreach, a skill in the partner-built Common Room plugin.